At a training company, a developer wants the embedded Zoom webinar page to show a moderator toolbar to the person running the session, a speaker badge to presenters, and a plain view to the audience. She needs a way to tell them apart in the browser.

The Zoom plugin's Meeting SDK webinars reference, in Anthropic's knowledge-work-plugins repository, does this on the Web SDK's `user-updated` event. It looks the user up with `client.getUser(userId)`, checks `isHost` first, then checks whether `userRole` equals `'panelist'`, and treats anyone else as an attendee.

```javascript
client.on('user-updated', (payload) => {
  const { userId } = payload;
  const user = client.getUser(userId);

  if (user.isHost) {
    console.log('User is host');
  } else if (user.userRole === 'panelist') {
    console.log('User is panelist');
  } else {
    console.log('User is attendee');
  }
});
```